A file that lies outside every allowed write path is not always safe from writes. If it already has a hard link (a second name for the same file) inside a writable path, a Linux sandbox lets a command write to it through that name, although the command is unable to make the link itself. No guarantee either way is given for macOS. This caveat applies to Anthropic Sandbox Runtime (srt).